After an upgrade to `anthropic` 1.0 or later, a Python program that hands its own transport or limits object to the Claude API client may see that object refused, or may see the request fail. The likely cause is a plain `import httpx`. The SDK's HTTP layer has been `httpx2` since 1.0, and objects from the `httpx` package do not work with it. Changing the import fixes the origin of those objects:

```python
import httpx2 as httpx
```